The Hostinger Connector plugin for Claude Code has no commands to memorize. A user describes the goal in plain language, and Claude selects the right tool or deployment skill. The marketplace listing suggests trying these prompts: "deploy my static site to Hostinger", "deploy this Next.js app to example.com", "create an A record pointing example.com to 1.2.3.4" and "show VPS metrics for the last 24 hours".